A Claude Code channel can act as a webhook receiver. In that role, the channel, which is an MCP server that pushes events into a running local session, brings in webhooks from CI, an error tracker, a deploy pipeline, or another external service. Each webhook arrives where Claude already has your files open and remembers what you were debugging. Channels are in research preview, and events get through only while the session is open.